A client SDK, in Anthropic's tooling, is a general-purpose client for the Claude Messages API that targets one programming language. Anthropic publishes one each for Python, TypeScript, C#, Go, Java, PHP, Ruby, and Rust. Of those eight, only the Rust SDK is in beta. A developer who wants application code to call the Messages API picks the client SDK that matches the language of that code.